**Does the Anthropic Java SDK have constants for beta flags?**

*I'd like to avoid typing beta flag names by hand when I use beta features of the Claude API. Is there a class with constants, and where is it?*

Yes, the class is `AnthropicBeta`, and it provides the beta-flag constants. Its package is `com.anthropic.models.beta`:

```java
import com.anthropic.models.beta.AnthropicBeta;
```

Two similar package names are easy to mix up here. `com.anthropic.models.beta` is the home of `AnthropicBeta`, whereas `com.anthropic.models.beta.messages`, one segment longer, contains the types for the beta endpoint, such as `BetaMessage` and `BetaStopReason`. Java code that needs both a flag constant and the beta message types imports from both packages.